`/voice` is the command for dictating prompts in the Claude Code CLI: run it, then hold the space bar. Other platforms have their own method. On Desktop, press the voice button, shown as a microphone icon. On iOS, enable dictation in your system settings. On macOS, hitting fn twice starts system dictation in any terminal. Claude Code's voice capability is off by default and may be disabled by your organization's policy.